**Who said Claude was taking customer service to "truly human quality"?**

That was Fergal Reid, a VP of AI, in a customer quote on Anthropic's customer support solutions page. His full sentence reads: "With Claude, we're not just automating customer service—we're elevating it to truly human quality." Reid then names a consequence for the people on support teams, saying the shift lets them think more strategically about customer experience and about what makes interactions genuinely valuable. The statement is his own assessment of his company's results with Claude, and it mentions no specific Claude model.